A consultancy's provisioning tool follows one routine for every label it puts on a Claude project: fetch the allowed values, register the new one if it's missing, then apply it. For the engagement-name label, the first two steps fail with `400`.

The tool works with project tags in the Claude Admin API, a beta feature sent with the header `ce-project-tags-2026-10-09`. Its `error.details.error_code` reads `tag_key_not_list`. This tag key takes any value, so its values can't be listed, and nothing can be added to them.

The registration step is unnecessary for such a key. The tool should set the value on the project without adding it first. The developer changes the routine so that keys taking any value skip straight to setting the tag, and keeps the add step for keys that take only values on their list.